**Reading an Amazon Bedrock model ID: Claude Opus 5.6 for a Claude Opus 4.7 application**

Consider the string that Amazon Bedrock lists for Claude Opus 5.6:

```text
global.anthropic.claude-opus-5-6
```

Every other platform lists the bare `claude-opus-5-6`. The longer Bedrock form raises three questions for a team leaving Claude Opus 4.7.

**Where may requests go?** The leading `global` lets AWS route them worldwide. An application that keeps its requests within one geography needs the prefix for that geography instead. The prefix that worked before is not guaranteed, so check which prefixes Claude Opus 5.6 takes before switching.

**Which endpoint accepts the string?** It is meant for `bedrock-runtime`, which offers the `InvokeModel` and `Converse` APIs. An application on `bedrock-mantle` should consult that endpoint's supported models. When Claude Opus 5.6 is not among them, the application calls `bedrock-runtime`. Before changing endpoints, the team checks support for the features it relies on, token counting being one example.

**What does the model at the end do differently?** Compared with Claude Opus 4.7, and equally with Claude Opus 4.8, Claude Opus 5.6 costs less per token. Among other changes, thinking is always on, the default effort is lower, and a tool call cannot be forced. The accepted `tool_choice` types are `auto`, which is the default, and `none`. A team that needs a tool call from Claude Opus 5.6 asks for it in the prompt, and a team that wants less thinking lowers the effort level.